"Text only" is a limit on live previews in Claude Managed Agents (beta), the opt-in `event_start` and `event_delta` events that let a client render output before a model request finishes. The content that gets previewed is assistant text, meaning the text of an upcoming `agent.message` on the thread the connection is reading. Three kinds of activity are never previewed: tool use, tool results and MCP results. A client should not wait for incremental fragments of any of them.